A peer comparison table that lacks its statistical summary is to be reported as an ERROR under Anthropic's initiating-coverage skill. The rows Claude must confirm at the bottom of the table are Maximum, 75th Percentile, Median, 25th Percentile and Minimum. The data is read from the financial model's `Comparable Companies` tab, one of the valuation tabs contributed by Task 3. This critical verification applies to Table 5, Comparable Companies, in Task 5 of the skill, which lives in the equity-research plugin of the anthropics/financial-services repository.